An Anthropic engineer built a showcase app in the weeks before a model launch. The launch has now happened, and he asks whether he can publish the app and its write-up exactly as they stand.

In the claude-code-playground repository, which Anthropic DevRel maintains on GitHub, he cannot do so yet. The entry README template sets two rules on the Model line under "How it was built". The line must list the publicly available model or models used, and it must call them by their public name. The template also states: "Anything built before a launch must be re-run on the public model before it lands here."

He therefore runs the demo again on the public model and records that model's public name in his README. Launch demos in the repository are shared with the exact prompt and setup so that readers can try them themselves.